An office manager is gathering company handbooks in a Claude project so they can be referenced across conversations. He has about 40 short documents and one 45MB manual, and he recalls that a chat takes at most 20 files.

Project files follow different rules from chat uploads. A project has no cap on the number of files, so 40 documents are acceptable as long as their total content fits within Claude's context window. The per-file size limit is lower, though: 30MB in a project, against 500MB in a chat. His 45MB manual is too big for the project, and dividing it into smaller sections would bring each part under 30MB. Additional token limits may apply as well, based on the length of the extracted content.